For a seminar, a graduate student needs a practitioner's list of the abilities that AI must have to complete long engineering jobs independently. Factory CTO Eno Reyes supplied one in Anthropic's Factory case study, which covers the company's use of the Claude 3 model family in its autonomous Droids for software engineering. "We're trying to model human cognition," Reyes said, and he called for systems that are agentic in nature. His list included planning, subgoal decomposition, reflection on failure and refinement of tasks as the systems act. He also named short-term and long-term memory, the ability to retrieve information and the ability to use tools. Reyes concluded: "Anthropic and Claude have consistently delivered what we need to get there."